Why would removing `web_search` from a follow-up request make the Claude API return a validation error? When the API pauses its server-side loop on a long turn, the pause can fall after Claude has requested a search but before the search has run. The continuation still needs that tool's definition. The pending request appears as a `server_tool_use` block at the end of the response whose stop reason is `pause_turn`.